**I assumed the `/summarize` command in Anthropic's research-agent demo just produces a loose recap in whatever shape Claude likes. Is that right?**

No. The `/summarize` command in the research-agent demo of anthropics/claude-agent-sdk-demos prescribes a fixed structure. Its "Summary Requirements" list six numbered parts, in this order:

1. Executive Overview
2. Key Insights
3. Detailed Findings by Topic
4. Contradictions and Uncertainties
5. Knowledge Gaps
6. Source Quality Assessment

Each part comes with its own instructions about what to include. The first three present what the research notes found, moving from a single paragraph to ranked bullets to a note-by-note account. The last three deal with the limits of the research: where sources conflicted, what remained unanswered, and how reliable the sources were.